Dreams, in Claude Managed Agents, is a job that works on an agent's stored memory. It reads a memory store, meaning a collection of text documents that an agent reads and writes so information persists across sessions. It also reads the transcripts of past sessions. From these two inputs the job writes its output, which is a new memory store with the content reorganized.